Two weeks was the turnaround for a donor query before the change, and minutes afterward. Advancement staff gained immediate access to filtered, personalized reports, and Anthropic's account elsewhere calls the new results instant. The mechanism was search powered by Claude across institutional data, and the institution reporting the improvement in Anthropic's Claude Enterprise case study was Syracuse University.